The automated data science pipeline in Anthropic's "Building Effective AI Agents" guide is a hypothetical example of a sequential workflow. A scoping agent determines whether a request is descriptive, diagnostic, predictive or prescriptive and routes it. Next, a data engineering agent extracts, cleans and prepares datasets. An analysis agent then runs the analysis or flags complex requests for a human data scientist with a detailed handoff package. Before delivery, results are either automatically validated and approved or queued for review by a senior data scientist.